**Mapping job states onto a tool result**

A job queue may track many states, but a Claude API `tool_result` block can express just three through its `status` field. Work that continues maps to `running`. Work that is over maps to `completed`, which an application can also signal by leaving out both `status` and `is_error`. Work that ended in an error maps to `failed`. No fourth value exists, so any other state in the application's own system has to be translated into one of these before it goes in `status`.